**Q: Smallest possible code to create an MCP server object in Python?**

On version 1 of the MCP (Model Context Protocol) Python SDK, it takes an import and a single line:

```python
from mcp.server.fastmcp import FastMCP

mcp = FastMCP("DocumentMCP", log_level="ERROR")
```

The first argument, `"DocumentMCP"` here, is the server's name, and this example also sets `log_level` to `"ERROR"`. The resulting `mcp` object is what you use afterward to define tools with the `@mcp.tool` decorator. Check your installed version first: version 2 of the SDK renamed `FastMCP` to `MCPServer`, and this import fails there. Installing `"mcp[cli]<2"` keeps you on version 1.